To try a first session from your own machine, you need a local route to the self-hosted Claude Managed Agents server running in the cluster. Clients should connect to `127.0.0.1` on port 8400, not to `localhost`, and only once you know the forward owns that port. Another program holding it could read your keys, so free the port and rerun if the forward fails. The command that refuses to start on an occupied port, with a new install's names, is:

```bash
kubectl -n cma-server port-forward --address 127.0.0.1 svc/cma-server 8400:8400
```